An auction house wants a cataloguing tool that looks at photos of antique clocks, reads decades of past sale descriptions, and writes each new lot entry. A manager also hopes it will hand back a retouched picture of every clock.

Claude Opus 5 covers the first part. It accepts text and images as input, so the photos and the old descriptions can both be sent to it. Its context window, the amount of material it can work with at once, is 1M tokens. On the current tokenizer that is roughly 555k words or 2.5M Unicode characters, which gives the developer a yardstick for how much of the text archive fits.

The retouched picture is outside its range, because Claude Opus 5 outputs only text. The developer can call `claude-opus-5` for the written entries and must handle image editing some other way.